While reviewing his company's Claude Code setup, an infrastructure lead notices that the secret used to register machines sits on every host where user sessions run. He wants it in fewer places.

That layout is how a fixed fleet works in Claude Code self-hosted environments (public beta on Team and Enterprise plans): every runner host has the environment secret and also runs user sessions. On-demand runners, which boot one runner per session, improve this credential hygiene.

In that mode an orchestrator process polls Anthropic for spawn requests and calls a `spawn-runner` hook that he writes. The benefit depends on placement. When the hook starts each runner on a different host from the orchestrator, the environment secret stays only on the orchestrator host, away from user sessions. A spawned runner receives a single-use work order instead, which registers exactly one runner and then expires.